**Web search, code execution and MCP connectors in replayed requests**

Web search, code execution and MCP connectors are server-side tools: they execute on the Claude API's side. When a captured Messages request that declares them is resent, for instance to measure preserved thinking on Claude Fable 5.2, they run again if the model calls them. The application's own tools behave differently, because their results already sit in the captured messages and the replay does not invoke them. Every request replayed to `/v1/messages` is billed, whichever tools it declares.